**Is `~/.claude/settings.json` a good place for `crossSessionInbound: accept`?**

*I'm lazy and don't want to pass a flag every time I launch a `claude -p` worker. Can I just put the accept setting in my user settings once?*

That works. Adding this to `~/.claude/settings.json` lets a Claude Code `-p` worker take messages from your other sessions unattended:

```json
{
  "crossSessionInbound": "accept"
}
```

Be aware of two consequences. The value isn't limited to the worker, so your other Claude Code sessions pick it up as well. It also doesn't override a project: where the project sets `crossSessionInbound` to `hold` or `refuse`, that value stays in force. To get past a `hold` or `refuse` in the project's `.claude/settings.json`, put `accept` in the worker's `--settings` value instead.